# Briefing: why Claude for Manufacturing has a file about secrets

Claude for Manufacturing is a plugin in Anthropic's `claude-plugins-official` GitHub repository. Its twelve skills cover plant work such as quoting make-to-order jobs, writing nonconformances and 8Ds, diagnosing breakdowns and reporting the morning numbers. According to its README it is a reference implementation: it is not actively maintained or monitored, it does not accept contributions, and it is provided as is, without warranty.

**The rule.** The plugin's setup skill, `onboarding`, captures a small set of commercially sensitive values, such as the plant's labor rate. The shared file `shared/secret-config.md` states the first rule for handling them:

> Storage — the encrypted/secret side of config, not a plain-text config file that could be committed to a repo or copied between customers. The rest of the config can live in the clear.

**The gap it closed.** That wording once appeared in three skills, `onboarding`, `quote-build` and `daily-production-report`, with no mechanism behind it. A rate could therefore never actually be stored. Because `quote-build` blocks any line that a missing rate feeds, every quote would have blocked on labor and burden (the overhead rate). `secret-config.md` defines what the rule means in a running plugin, so that no skill has to invent its own version.

**What falls outside the rule.** Standard cost is not kept with the sensitive rates. It comes from the plant's ERP system, where plenty of internal people already see it. The other things that `onboarding` collects count as preferences, not secrets, and live in the readable config profile. They are export paths, shift boundaries, vocabulary, the capability profile, templates, standards and clauses.